**Which headers are mandatory for List Compliance Groups?**

*I've integrated with the Claude API before and always treated `x-api-key` as the one header you can't skip. Is it the same for `/v1/compliance/groups`?*

For `GET /v1/compliance/groups`, the required header is `anthropic-version`, a string. The `x-api-key` header is also a string, but it is optional on this endpoint. Anthropic's example request leaves `x-api-key` out and sends a compliance API key as a Bearer token in the `Authorization` header:

```bash
curl https://api.anthropic.com/v1/compliance/groups \
    -H 'anthropic-version: 2026-10-21' \
    -H "Authorization: Bearer $ANTHROPIC_COMPLIANCE_API_KEY"
```

That example sets `anthropic-version` to `2026-10-21`. Make sure your client includes the version header on every request to this endpoint.